A client call pulled Martin, a real estate attorney, away halfway through setup. He comes back the next day unsure whether he must begin again.

The legal-builder-hub cold-start interview, in Anthropic's anthropics/claude-for-legal repository, has Claude read `~/.claude/plugins/config/claude-for-legal/legal-builder-hub/CLAUDE.md` and act on one of four states:

- If the file does not exist, Claude starts the interview.
- If it contains `<!-- SETUP PAUSED AT: -->`, Claude greets the user and offers to resume from that section.
- If it has `[PLACEHOLDER]` markers but no pause comment, the template was never completed, so Claude offers to start fresh or resume where the placeholders begin.
- If it is populated, with neither placeholders nor a pause comment, setup is skipped unless `--redo` is given.

With either a pause comment or leftover placeholders in his file, Martin is offered a way to resume.